**Q: I assumed every reply should go into chat history. Is that also true for truncated replies and refusals in a Python MCP client?**

The Model Context Protocol (MCP) Python client tutorial keeps neither. When the Messages API returns `stop_reason` `max_tokens`, the reply was cut off. The client displays the partial text, flags it as incomplete, and leaves it out of the conversation. A `stop_reason` of `refusal` means Claude declined to answer, so the client reports that and removes the query itself from the conversation:

```python
if response.stop_reason == "refusal":
    # Drop the refused query so a follow-up doesn't send it again.
    del self.messages[history_length:]
    final_text.append("[The model declined to answer; the query is not kept in history]")
    break

final_text.extend(content.text for content in response.content if content.type == "text")

if response.stop_reason == "max_tokens":
    final_text.append("[Reply cut off at the max_tokens limit]")
    break
```

`history_length` is the message count recorded before the query was added, and `final_text` holds the user-facing output.